**Q: We deny `CallWithBearerToken` for `LONG_TERM` tokens, so I assumed people couldn't create long-term Amazon Bedrock API keys anymore. Is that right?**

No. That policy governs use. Denying `bedrock-mantle:CallWithBearerToken` and `bedrock:CallWithBearerToken` when the token type equals `LONG_TERM` stops calls to Amazon Bedrock made with a long-term bearer token, but it doesn't stop anyone from generating one.

Restricting generation takes different policies. The Amazon Bedrock User Guide has them, along with a sample of the blocking policy, under [Control permissions for generating and using Amazon Bedrock API keys](https://docs.aws.amazon.com/bedrock/latest/userguide/api-keys-permissions.html). If you want long-term tokens to be neither created nor used, you need both kinds of policy.